`kernel.apparmor_restrict_unprivileged_userns` is enabled by default on Ubuntu 24.04 and later. It allows `unshare(CLONE_NEWUSER)` but strips capabilities from the resulting namespace. Anthropic Sandbox Runtime (srt) is affected because both bubblewrap and its seccomp isolation layer need capability-bearing user namespaces. The restriction can be disabled with the command below, or an AppArmor profile can grant `userns` to the relevant binaries.

```bash
sudo sysctl -w kernel.apparmor_restrict_unprivileged_userns=0
```